# Decision guide: a plaintext or an encrypted advisor

The advisor tool in the Claude Messages API (type `advisor_20260301`, in beta under the header `advisor-tool-2026-03-01`) lets an executor model get guidance from an advisor model. The ID in the tool's `model` field settles whether your application can read that guidance.

| Advisor model | `content.type` of the result | Field with the advice |
| --- | --- | --- |
| Claude Opus 4.8, Claude Opus 4.7, Claude Opus 4.6, Claude Sonnet 5, Claude Sonnet 4.6 | `advisor_result` | `text`, plaintext |
| Every other advisor model, such as `claude-opus-5-6` | `advisor_redacted_result` | `encrypted_content`, encrypted |

**Do you want to see the advice in your own code?** Pick from the first row, for example `claude-opus-4-8`. If only the executor needs the guidance, an encrypted advisor serves, since the executor can read what your application can't.

**Does your executor accept that advisor?** Executor and advisor have to make a valid pair. Certain executors work only with advisors that return encrypted advice, and with those executors readable advice isn't available. A `claude-sonnet-5` executor can use either `claude-opus-5-6` or `claude-opus-4-8`.

**What will the calls cost?** The advisor's calls are priced at the rates of the model named in the tool definition, so this choice sets the price of advice as well as its format.

**Will the advisor change during a conversation?** If so, write code for both values of `content.type`. Changing the advisor also modifies `tools`, and a conversation that contains thinking blocks calls for extra care before that edit is made.